**Annotated specification: a pull-request reviewer on the Claude API**

This specification assigns each source of output tokens to the control that governs it. The reviewer is an agent that previously ran without thinking and is moving to a Claude model where thinking is always on.

**Visible review text.** Length is set in the prompt by defining the exact format and showing a sample:

```text
Reply in exactly this shape:
VERDICT: approve | request changes
REASON: one sentence

Example:
VERDICT: request changes
REASON: The new query is missing an index on user_id.
```

**Unreviewable input.** When a diff is empty or garbled, an explanation has no value to the pipeline. The prompt adds the line below, and the same string is registered as a stop sequence, so generation halts once Claude produces it:

```text
If you cannot review the diff, output <CANNOT_REVIEW>.
```

**Reasoning.** The prompt format above addresses only what the reader sees. Reasoning length is adjusted through the effort parameter, `output_config.effort`. The forecast should allow for higher output billing after the move, because a workload that had no thinking can be charged more output tokens on an always-thinking model. Effort is the principal control over that spend, and its level will be chosen by testing against the team's evaluation set.

**Token ceiling.** `max_tokens` plays no part in shortening reasoning. It is set to 64,000, the recommended value for agentic work and the published starting point at `xhigh` or `max` effort, with streaming enabled. One check comes before deployment: if the Effort parameter documentation gives a different `max_tokens` recommendation in the target model's section, that number replaces 64,000.